Declaring an MCP server on a Claude API request is only half of the setup in Java. A request that calls `.addMcpServer(...)` must also add a toolset with an MCP server name, and the Java SDK's class for that toolset is `BetaMcpToolset`. Together the two calls make up the MCP connector, a beta feature reached with `client.beta().messages()`. The toolset call that accompanies the server declaration looks like this:

```java
.addTool(BetaMcpToolset.builder()
    .mcpServerName(...)
    .build())
```